**Q: My Claude Managed Agents session has lots of finished subagents sitting idle. Those don't use up the thread limit, do they? Only active ones?**

Idle ones do count. In multiagent orchestration (beta), a session can have at most 25 child threads at a time, whether they are working or idle. Each subagent, meaning an agent that the session's agent delegates a task to, works in its own session thread, and that thread remains until you archive it.

Two kinds of thread fall outside the count of 25. One is the threads of a workflow run, the background program that runs many agents in phases. The other is advisor threads, which belong to the advisor model that the primary thread consults. A session with 20 idle and 5 busy subagent threads is therefore at the cap.